**I maintain my skills in a dotfiles checkout. If I symlink one into both my home folder and a project, will Claude Code follow the link, and will the skill show up twice?**

Claude Code follows it and loads the skill only once. In the enterprise, personal, or project skill location, the `<skill-name>` entry may be a symlink to a directory elsewhere on disk, and Claude Code reads `SKILL.md` from the link's target. For example:

```bash
ln -s ~/dotfiles/skills/review ~/.claude/skills/review
ln -s ~/dotfiles/skills/review .claude/skills/review
```

Both entries point at one target, so the `review` skill loads a single time. This rule covers those three locations. Plugin skills handle symlinks differently, so don't assume the same behavior for a skill shipped inside a plugin.